A pending tool call blocks on-demand compaction, the Claude API beta `compact-2026-09-04` that summarizes a conversation when a request includes `"compaction": {"type": "summarize"}`. The API rejects a compaction request if its last assistant turn is still waiting on a tool result. The order of operations is therefore fixed: send the tool results, then compact the `messages` of a request that includes them.